A marketing analyst likes to multitask. While Claude updates her campaign workbook in Excel, she types notes into cells, launches a macro, and pulls in fresh data. Excel keeps stalling.

Claude for M365 sends each step to Office and waits, and Office runs one step at a time. She should therefore let each step finish. While Claude works, she should not click, type, edit, run macros, or start a data refresh.

Two special cases have simple answers. If a data refresh is already running, she can wait for it to finish or stop it with Esc or Stop Refresh. If Office shows a prompt asking whether to keep running the add-in, she should choose to continue.